How long will it take to bring a hand-built setup under Terraform? The lead developer of a hiking-trail conditions reporter has one Claude agent, several skills and a deployment that uses a GitHub repository, and he hopes that generated code covers all of it.

The Anthropic Terraform provider generates resource blocks for imports with `terraform plan -generate-config-out=generated.tf`, but each of his three resource kinds needs manual additions in that file:

- **Agent:** the URLs in `mcp_servers` are sensitive and are left `null`.
- **Skills:** skill files can't be imported. They go in each skill's `file` blocks.
- **Deployment:** secrets for its GitHub repository can't be imported. They go in the write-only arguments, which have names ending in `_wo`.

His estimate should include gathering those URLs, files and secrets. With them in place, `terraform plan` checks the result and `terraform apply` finishes the import.